Consider a job that reads 10 million input tokens and writes 2 million output tokens. At $3 per million input tokens and $15 per million output tokens, the bill is $30 plus $30, or $60. Sent through the Batch API, where both input and output are 50% off, the job costs $30. These are the base rates of Claude Sonnet 4.6, Anthropic's legacy Sonnet model.